Nadia, a contractor, tries to start a Claude Code cloud session and is refused. She is sure she signed in to claude.ai, though she also has an API key left over from another project. Two releases made the refusal message worth reading closely.

Version 2.1.296 (October 9, 2026) improved the errors for a refused cloud session so that they say why the organization's policy couldn't be loaded, and name an API key or auth token that overrides the claude.ai login. If Nadia's old key is taking precedence, the error names it.

Version 2.1.299 (October 14, 2026) covered the case where the claude.ai login was rejected or has expired. That error now says to sign in again with:

```
claude auth login
```

The wording tells Nadia whether to look at the policy, the overriding credential or the login itself.